**Is the MCP tool list frozen when the agent is created?**

*I assumed the policy I set on an MCP toolset only applies to the tools the server had that day, and that new ones fall back to asking. True?*

False. In Claude Managed Agents (beta), the policy in `default_config.permission_policy` on an `mcp_toolset` entry covers the MCP server's current tools and also the tools it adds later.

Suppose a server offers only read tools when you choose `always_allow`, and later gains a tool that deletes records. That new tool runs without a check too, because it falls under the same toolset policy. For this reason, `always_allow` belongs only on an MCP server that you trust. If a person must approve each call, including calls to future tools, use `always_ask`.